Every thirty seconds, Oskar's agent host asks each connected server for its full tool catalog, just in case something was added. Most of those requests return the same answer, and he wants to refresh only when there is news.

The Model Context Protocol (MCP), specification version 2026-07-28, offers an optional update sequence for servers that declared the `listChanged` capability. It runs in four steps:

1. The client sends `subscriptions/listen` with `toolsListChanged: true`.
2. The server answers with `notifications/subscriptions/acknowledged`.
3. Later, when its tools change, the server sends `notifications/tools/list_changed`.
4. The client sends `tools/list` again and receives the updated tools.

Oskar can drop his timer for those servers, open the listening stream, and re-request the list when the change notification arrives. The fresh tool definitions come from that second `tools/list` call.